**Q: I'm writing middleware for the Anthropic Ruby SDK. I believe connection failures already count as retryable and that I can opt my own failures in. Do I have that right?**

Both parts are right. `APIConnectionError` represents a transport failure with no status, and the client counts it as retryable. `APITimeoutError` sits beneath it. `APIConnectionError` shares a parent, `APIError` (`url`/`status`/`headers`/`body`), with `APIStatusError`, the class used when the service answers with an error. For your own failures, use `RetryableError`. Middleware can raise it directly or wrap it anywhere in the exception's `cause` chain, and either form opts the failure into the retry loop.